A crossword publisher's grid-checking assistant replaces every shell complaint with the words "Something went wrong." A missing program and a locked file therefore look identical in the conversation.

When an application implements the Claude API's bash tool (`bash_20250124`), the shell's own error text is what goes back to Claude. It becomes the `content` of the `tool_result` block that answers the command, with `is_error` set to `true` to mark the call as failed. For a command that doesn't exist:

```json
{
  "type": "tool_result",
  "tool_use_id": "toolu_01A09q90qw90lq917835lq9",
  "content": "bash: nonexistentcommand: command not found",
  "is_error": true
}
```

A permission problem takes the same shape, with `content` such as `bash: /root/sensitive-file: Permission denied`. Either block is sent inside a `user` message, and its `tool_use_id` identifies the request that failed. The publisher can drop the generic wording and forward these messages.